**`CLAUDE_CODE_RESUME_INTERRUPTED_TURN` and `user_message_uuid`**

Under `CLAUDE_CODE_RESUME_INTERRUPTED_TURN`, Claude Code generates a prompt to continue an interrupted turn. In the TypeScript Agent SDK, `user_message_uuid` on the continued turn at first echoes the interrupted turn's last prompt when that prompt was a regular message you sent (one without `isSynthetic: true`), whether it opened the turn or was picked up during it. This echo requires Agent SDK v0.3.268 or later. With any other last prompt, the continued turn initially answers no message of yours. A regular message picked up between tool calls becomes the answered one. `resume_reason` separates the continued turn's frames from the interrupted attempt's.